**How memories are located inside a store**

Memories in a memory store are arranged hierarchically, at locations such as `/projects/foo/notes.md`. Four rules apply: the location begins with `/`, letter case matters, no two memories in one store share it, and it cannot exceed 1,024 bytes. A Terraform configuration using the Anthropic provider reads this location from the `path` field of each item in the `anthropic_beta_bedrock_memories` data source.